# Questions developers ask before adopting Claude API version 2026-10-21

**My application uses an Anthropic SDK. What decides the API version it sends?**
The SDK's major version decides it. Each major release sends requests with the Claude API version that was current when it came out. To move from `2023-06-01` to `2026-10-21`, install the first major version for your language that uses the newer API version.

**Which release is that for .NET?**
For C#, it is version 13.0.0 of the `Anthropic` package. Six companion packages have a 1.0.0 release that needs `Anthropic` 13.0.0: `Anthropic.Bedrock`, `Anthropic.Vertex`, `Anthropic.Foundry`, `Anthropic.Aws`, `Anthropic.GoogleCloud` and `Anthropic.Mcp`. Raise any that you use to 1.0.0 in the same upgrade. A clean install proves little here, because an older companion package still installs beside 13.0.0 and can then fail at run time.

**I send raw HTTP requests. What do I change?**
Without an SDK, the `anthropic-version` header selects the version. Set it to `2026-10-21`:

```bash
curl https://api.anthropic.com/v1/messages \
  -H "x-api-key: $ANTHROPIC_API_KEY" \
  -H "anthropic-version: 2026-10-21" \
  -H "content-type: application/json" \
  -d '{
    "model": "claude-opus-5-6",
    "max_tokens": 1024,
    "messages": [{"role": "user", "content": "Hello, Claude"}]
  }'
```

**Are there calls that have to stay behind?**
Yes, on Amazon Bedrock. That platform offers `2026-10-21` only for Claude 4.7 and later models. A Bedrock call to a model numbered 4.6 or lower must keep its present API version. With an SDK, that means remaining on the SDK version installed today. If your code sets the API version itself, it goes on sending the same value as now. Such calls can adopt `2026-10-21` once they have been switched to a Claude 4.7 or later model.